# How to check whether Claude Code already uses your organization's LLM gateway

An LLM gateway is your organization's proxy between Claude Code and the model provider. Your administrator may already have supplied its address and credential by way of managed settings, device management, or an `apiKeyHelper`, in which case Claude Code loads them at startup. Three steps tell you whether that happened.

**1. Launch Claude Code and look at the first screen.** Run `claude`. A screen titled **Sign in to your organization's gateway** means you press Enter and sign in with your company account. If a different login screen appears, you have two options: ask your administrator how to sign in, or configure the gateway in Claude Code yourself.

**2. Read the Status tab.** Inside a session, run `/status`. The menu opens on the **Status** tab.

* Look for `Anthropic base URL`. Claude Code shows this line only when a gateway address is set, so its absence means Claude Code isn't pointed at the gateway and you need to configure it.
* Look for `Auth token` or `API key`. When the line names `ANTHROPIC_AUTH_TOKEN`, `ANTHROPIC_API_KEY`, or an `apiKeyHelper`, a gateway credential is active.
* Look at `Login method`. If it names a claude.ai account and your gateway credential shows up on no other line, set the credential yourself.

**3. Send a test prompt.** Close the `/status` menu and type any prompt. An ordinary reply from Claude with no error confirms that the gateway connection works. If the status lines look correct and the prompt still fails, move on to troubleshooting the gateway error.